The reseller program for the Claude Partner Network was introduced by Anthropic in an article dated Dec 14, 2026. That article, titled "Introducing the reseller program for the Claude Partner Network", appeared on Anthropic's Claude enterprise announcements page, which covers how enterprises and partners are adopting and building with Claude.